**`REPL` in a subagent's `tools` list**

`REPL` is the Claude Code tool that runs the JavaScript Claude writes in Code Mode, an experimental feature that is off by default and makes several tool calls in one step. When a subagent has a `tools` list, adding `REPL` to that list makes the subagent use Code Mode. This example lists it beside Read and Bash:

```yaml
tools: Read, Bash, REPL
```

Code Mode itself is turned on by setting `CLAUDE_CODE_EXPERIMENTAL_CODE_MODE` to `1`.